**Code review: a Python cache for Plugin objects**

The function under review processes Plugin objects from the Plugins API (Claude Enterprise organizations only, excluding Claude Platform (Claude Console) organizations and those with HIPAA readiness enabled), already parsed from JSON into dictionaries.

```python
def record(plugin, cache):
    key = plugin["name"]
    if cache.get(key, {}).get("updated_at") == plugin["updated_at"]:
        return
    cache[key] = {
        "updated_at": plugin["updated_at"],
        "live_version": plugin["latest_version_id"],
        "install": plugin["organization_installation_preference"],
    }
```

**Comment 1, the key.** `name` is unique only within a plugin marketplace, so Plugins with different `marketplace_id` values can collide. It stays fixed for an organization-owned Plugin, but a member who renames their own Plugin in claude.ai changes `name` and leaves `id` untouched. Key on `id`.

**Comment 2, the live version.** `latest_version_id` is the newest version. What members get in claude.ai is `served_version_id`. The two part ways whenever the newest version is not the served one, for example while a version saved in claude.ai awaits its content scan. Record `served_version_pinned` as well. It turns true once someone pins the served version, through Update Plugin or in claude.ai, and while it is false a newly stored version normally becomes the served one.

**Comment 3, the early return.** The RFC 3339 `updated_at` timestamp does not move when installation settings or shares change, so `install` would go stale. It does move on a served-version change, including pinning an unpinned Plugin to the version it already serves, and normally on a new version. A version saved in claude.ai that waits for its scan moves the timestamp on becoming the served version, and not necessarily on being stored.

```python
def record(plugin, cache):
    cache[plugin["id"]] = {
        "name": plugin["name"],
        "live_version": plugin["served_version_id"],
        "newest_version": plugin["latest_version_id"],
        "pinned": plugin["served_version_pinned"],
        "install": plugin["organization_installation_preference"],
    }
```